Only one Claude Code process on a machine refreshes the login token at any given moment, even when you have several terminals open with a session in each. The sessions all draw on the same saved login and coordinate among themselves when it needs renewing. This is how Claude Code handles authentication for parallel sessions on one machine.